**Q: The GPL is all about the freedom to change things, so I can edit the wording of the license itself too, correct?**

No. The GNU General Public License version 3 states: "Everyone is permitted to copy and distribute verbatim copies of this license document, but changing it is not allowed." The license is dated 29 June 2007 and carries a 2007 copyright of the Free Software Foundation, Inc. It describes itself as "a free, copyleft license for software and other kinds of works." The freedom to change applies to programs released under it, while the document may be passed on only verbatim. Anthropic's anthropics/skills repository reproduces it in `THIRD_PARTY_NOTICES.md` as the license for FFmpeg 7.0.2.